A product manager at an online bookstore has a long list of book blurbs to rewrite with Claude, and she would rather hand them over together than send one request, wait, and send the next. The Claude API's beta Message Batches API covers this case. A Message Batch is a group of Message creation requests submitted as one unit, and it is created with a POST to the batches path:

```
POST /v1/messages/batches
```

That call sends a batch of Message creation requests, so her blurbs can go out together. The method matters, because the same path serves two jobs. POST on `/v1/messages/batches` creates a batch, while GET on that path lists the Message Batches within a Workspace.